A tutoring platform uploads study notes that are set to lapse after one day. When a teacher extends an assignment to a full week, the PHP developer goes looking for a way to push back the date on notes that were already uploaded.

The Claude Files API has no such adjustment. A file's expiry is set with `expiresInSeconds` at upload time and can't be changed later. The developer therefore picks a lifetime that covers likely extensions when calling `$client->files->upload()` in the Anthropic PHP SDK (0.43.0 or later, no beta header). Allowed values run from 3,600 to 7,776,000 whole seconds, counted from the upload.

```php
use Anthropic\Core\FileParam;

$notes = $client->files->upload(
    file: FileParam::fromString($content, 'notes.txt', contentType: 'text/plain'),
    expiresInSeconds: 1209600, // 14 days
);
```

The choice matters because a message that references an expired file fails.